Dev, a freelance photographer, uses the web analytics platform Savri for his portfolio site. He would like Claude to read his traffic numbers, but he remembers connecting another service by hunting for a long secret string and pasting it into a settings box, and he wonders whether he must do that again.

With the Savri Claude Connector he does not. Its authentication is OAuth 2.0 with PKCE, and Savri's listing in the Claude marketplace states the practical result: "no API keys to copy." Dev authorizes the connection through a consent step, where read and write scopes are granted separately. After that, according to Savri, Claude accesses only the sites that Dev already has access to in his Savri account.